# Skill Versions in the Anthropic Go SDK

In the Anthropic Go SDK (`anthropic-sdk-go`), a skill is the resource at `/v1/skills/{skill_id}`, and its versions are nested beneath it. The service `client.Skills.Versions` offers four methods, which fall into two pairs according to the string that follows the context.

The first pair works on a skill's whole collection of versions, so both methods take a `skillID`. `New` sends POST /v1/skills/{skill_id}/versions with an `anthropic.SkillVersionNewParams` and returns `(*anthropic.SkillVersion, error)`. `List` sends GET to the same path with an `anthropic.SkillVersionListParams` and returns a `*pagination.PageCursor[anthropic.SkillVersion]`.

The second pair addresses one version at /v1/skills/{skill_id}/versions/{version}. Although that path names both a skill and a version, the positional string is `version`. `Get` issues GET and yields `*anthropic.SkillVersion`, while `Delete` issues DELETE and yields `*anthropic.DeletedSkillVersion`. Their params types are `anthropic.SkillVersionGetParams` and `anthropic.SkillVersionDeleteParams`.

```go
// client, ctx, skillID, version and the params values are prepared earlier.
created, err := client.Skills.Versions.New(ctx, skillID, newParams)
page, err := client.Skills.Versions.List(ctx, skillID, listParams)
fetched, err := client.Skills.Versions.Get(ctx, version, getParams)
deleted, err := client.Skills.Versions.Delete(ctx, version, deleteParams)
```

Both identifiers are plain Go strings, so the compiler accepts a skill ID where a version belongs. Variable names that match the signatures make such a mix-up visible to a reader.

The `PageCursor` type that `List` returns is shared with the List methods for user profiles, external keys and federation issuers. It is not universal, however: `client.Organization.APIKeys.List` returns `*pagination.Page[anthropic.APIKey]`.